**Q: Am I right that the report from the validate-data skill in Anthropic's Data Analyst plugin follows a set template, with a severity on each issue?**

A: That is correct. The skill's output template is titled "Validation Report" and has seven sections: Overall Assessment, Methodology Review, Issues Found, Calculation Spot-Checks, Visualization Review, Suggested Improvements and Required Caveats for Stakeholders. Every entry under Issues Found is rated High, Medium or Low and describes the issue and its impact. Under Calculation Spot-Checks, each metric is marked as verified or as having a discrepancy. Those two parts of the template look like this:

```
### Issues Found
1. [Severity: High/Medium/Low] [Issue description and impact]
2. ...

### Calculation Spot-Checks
- [Metric]: [Verified / Discrepancy found]
- ...
```